**Q: Claude Code writes something once and then stops, and I end up discovering the bugs myself. How do I get it to keep going until the thing works?**

Give it a way to check its own work in the same prompt as the task. Asking Claude Code to run, test, compare, or verify the result makes it iterate instead of stopping after one attempt. For a database change, you could send:

```text
write the migration, run it against the dev database, and confirm the schema matches
```

That prompt contains the task (write the migration), an action that exercises it (run it against the dev database), and a check (confirm the schema matches). Build your own prompts the same way, with the check included up front.